**Reference: mapping labels and cell states in `/claim-chart` patent charts**

Patent charts built with the `/claim-chart` skill, from the litigation-legal plugin in Anthropic's anthropics/claude-for-legal repository, use two vocabularies. A mapping label characterizes how the evidence relates to a claim element. A state is assigned to each cell. The two lists overlap but are not identical.

**Mapping labels for both infringement and invalidity charts**

- `literal`: the claim language reads on the accused feature or the prior-art disclosure.
- `literal-construction-dependent`: the element is literal under one construction of the claim and fails under another.
- `partial`: some of the element is present.
- `not-found`: the element is not present.
- `needs-evidence`: the available material does not allow a determination.
- `construction-dependent`: the outcome turns on how a disputed term is construed.

**Mapping labels limited to one chart type**

- `doe` belongs to infringement charts only. It stands for the doctrine of equivalents and marks an equivalent under function-way-result or insubstantial differences.
- `anticipation` and `obviousness-combination` belong to invalidity charts only.

**Cell states**

Every cell receives one of eight states: `mapped`, `mapped-doe`, `partial`, `not-found`, `needs-evidence`, `construction-dependent`, `anticipation` or `obviousness-combination`.

There are nine mapping labels and eight states. Six names appear in both lists: `partial`, `not-found`, `needs-evidence`, `construction-dependent`, `anticipation` and `obviousness-combination`. The names `literal`, `literal-construction-dependent` and `doe` appear only among the mapping labels in these two lists, while `mapped` and `mapped-doe` appear only among the states. A single row can therefore show different values in its two columns. The skill's sample dependent-claim row carries the mapping `literal-construction-dependent` alongside the state `mapped`.